# Troubleshooting: A New Claude Skill Isn't Used or Gives the Wrong Result

**Situation.** You created a skill through conversation with Claude, meaning a reusable playbook for one of your processes. In a later chat, the response doesn't follow that process.

**Check 1: Is the skill saved?**
Claude produces a skill file at the end of the conversation, and you save that file so the skill can work in future chats. Look in your skills, where you can see the ones you have and add or remove them.

**Check 2: Did Claude load the skill?**
Describe a task that the skill is meant to address. Then open the steps Claude took and search for one that loads the skill. That step shows that Claude recognized the situation.

**Where to look next.** Every skill has an instruction file called `SKILL.md`, and its two parts match the two possible outcomes of Check 2.

- *No loading step appears.* The top of `SKILL.md` carries the skill's name and a statement of what it does. Claude scans this information first when deciding whether or not to load and use the full skill in a conversation, so compare it with the task that you described.
- *The skill loads, but the outcome isn't what you expected.* Beneath the name and purpose are the instructions for doing the task. Compare them with the process that you intended.

**Fix.** Tell Claude what should change and ask it to update the skill. Run the test again with a task that the skill should handle, checking both the loading step and the result. Continue the cycle of testing and updating until the skill works effectively.